**Getting a person's typed approval to the permission check**

Yuki builds an operations console in which an engineer can type a note such as "go ahead and restart the staging server". She passed those notes along as side context for the automatic permission review, and assumed that every check would see them.

Her app uses the Claude Agent SDK for TypeScript, and the side channel is `classifierContext`. Version 0.3.347 updated the description of `classifierContext` to state a limit: the API's own auto mode check does not receive it. Words placed only there never reach that check.

The guidance for a person's typed words is to send them as a user message. Yuki changes her console so that whatever the engineer types goes into the conversation as a user message, and she stops relying on `classifierContext` to carry it to the API's auto mode check.